**OpenTelemetry `option` functions in the Anthropic Go SDK**

The Anthropic Go SDK's OpenTelemetry options are these functions:

- `option.WithOpenTelemetryTracesContentMode()` sets whether spans include prompts and responses.
- `option.WithOpenTelemetryTracesMaxContentBytes()` changes each span's content limit.
- `option.WithOpenTelemetryConversationID()` links calls into one conversation. The ID is exported in both content modes, so keep personal data and secrets out.
- `option.WithTracerProvider()` chooses the tracer provider that gets the spans.
- `option.WithOpenTelemetryPropagation()` controls the trace context and baggage headers.
- `option.WithoutOpenTelemetry()` turns spans off for one client.